Staffing for this Claude Platform beta doesn't end when the bucket is connected. Keeping data in a customer's own bucket, known as customer-owned storage, works only with Anthropic Human Review turned off, which leaves an ongoing review duty with the customer. An organization adopting Enterprise Frontier Safeguards (EFS) has to name its own people for that duty, and what they review are called Safety Cases.